Does a self-hosted Claude Managed Agents server connect straight to Anthropic? It does so in one case only, namely when its model calls are answered by the Claude API. The service that answers those calls is known as the inference provider. The Claude API fills that role unless you configure another provider in its place.